# Code review: a team setup script for Claude Code

A developer submitted this shell script for a team that maintains a Claude Code plugin and reaches models through an LLM gateway.

```bash
export CLAUDE_CODE_GATEWAY_MODEL_DISCOVERY_TIMEOUT_MS=3000
export CLAUDE_CODE_WORKFLOW_MAX_CONCURRENT_AGENTS=300
# TODO: build a harness that scores our plugin's evals
# TODO: show what Claude's Bash commands edited
```

All four review comments refer to features that Claude Code 2.1.269 added on September 11, 2026.

**Line 1.** This variable was introduced to extend the timeout for discovering models at the gateway's `/v1/models` endpoint. The default was 3 seconds, so 3000 milliseconds extends nothing. Choose a larger value if the gateway answers slowly.

**Line 2.** The value 300 is outside the range of 1–256. The variable raises the Workflow tool's limit on concurrent agents in a single run, and it was meant for inference-bound fan-outs. Confirm that the team's workflows fit that description.

**Line 3.** Look at `claude plugin eval` before writing a harness. It was added to run a plugin's eval suite against Claude Code and return scored, reproducible results, as JSON together with an HTML report.

**Line 4.** A built-in setting covers this. The release added a diff of the files that a Bash command changed to the Bash tool result, for cases where the Bash tool handles file edits. The setting is `bashEditDiffEnabled`, so it belongs in Claude Code settings.

The revised script follows, with example values and a last line that prints the eval command's usage.

```bash
export CLAUDE_CODE_GATEWAY_MODEL_DISCOVERY_TIMEOUT_MS=10000
export CLAUDE_CODE_WORKFLOW_MAX_CONCURRENT_AGENTS=64
claude plugin eval --help
```